The Perspective AI connector lets Claude change things as well as read them. Its Claude marketplace listing spells out four kinds of change. Claude can create invite links for participants. It can send results to Slack, HubSpot, Gmail or a webhook, through automations that the user sets up. It can overwrite the settings of a study. It can also delete automations, and that deletion is permanent.